A solo founder who sells outdoor gear runs everything on Amazon's cloud. She has the shopping agent from Anthropic's commerce-agents repository working locally on the Claude Agent SDK and wants the shortest change that sends its model calls through AWS Bedrock.

The repository's deployment guide gives a four-step pattern: build the options, add the Bedrock variables, set a Bedrock model id, and open the client.

```python
from claude_agent_sdk import ClaudeSDKClient
from shopping_agent_sdk import make_options

options, toolset = make_options()
options.env.update({"CLAUDE_CODE_USE_BEDROCK": "1", "AWS_REGION": "us-east-1"})
options.model = "us.anthropic.claude-sonnet-5-5"
async with ClaudeSDKClient(options=options) as client:
    ...
```

This works because the SDK starts the Claude Code CLI, which reads its platform from the environment. `CLAUDE_CODE_USE_BEDROCK` switches it to Bedrock, `AWS_REGION` names the region, and `options.model` carries the id `us.anthropic.claude-sonnet-5-5`. Credentials come from the AWS standard chain, so no key appears in the code.